**Q: I already know which Claude model I care about. Is there a call that returns details for that one model only?**

Yes. The Claude API has a beta endpoint named Get a Model for this job. Send a `GET` request to `/v1/models/{model_id}`, replacing `{model_id}` with the model you want, and the response describes that single model:

```bash
curl https://api.anthropic.com/v1/models/$MODEL_ID \
    -H 'anthropic-version: 2026-10-21' \
    -H "Authorization: Bearer $ANTHROPIC_API_KEY"
```

The model is selected through the URL path. What comes back is one `BetaModelInfo` object for the model you named, so the method to remember is `GET` and the path is `/v1/models/` followed by the model's identifier or alias.